**Q: Which desktop actions can I implement for the computer toolset in TypeScript, and where do I find what arguments each one gets?**

A subclass of `BetaAbstractComputerToolset20260801` in the Anthropic TypeScript SDK (beta) can override these tools: `key`, `hold_key`, `type`, `cursor_position`, `mouse_move`, `left_mouse_down`, `left_mouse_up`, `left_click`, `left_click_drag`, `right_click`, `middle_click`, `double_click`, `triple_click`, `scroll`, `wait`, `screenshot` and `zoom`. One name differs: the method for the `type` tool is `type_`, with a trailing underscore.

The `input` argument holds what the model sent. Its type follows the pattern `BetaComputer<Tool>Input`, imported from `@anthropic-ai/sdk/resources/beta`, and that type's doc comment is the tool's contract. For example, with `this.backend` as your connection to the desktop:

```ts
protected override async type_(ctx: BetaToolsetCallContext, input: BetaComputerTypeInput) {
  await this.backend.type(input.text);
}
```